**After approval, a custom tool still needs you**

Approving a call to a custom tool does not finish the job in Claude Managed Agents, which is in beta. Executing that tool and returning its result remain tasks for your application. Every blocking call has to be resolved before the session moves on, and you may batch the confirmations by listing several of them in one `events` request. The approval itself is a `user.tool_confirmation` event with `"result": "allow"`, the value that lets the tool run.